# Prompt cache scope in Claude Code

The prompt cache in Claude Code is effectively scoped to a single machine and directory. The API caches by exactly matching the prefix, the start of each request, and Claude Code's prefix contains local details. The system prompt embeds your auto memory paths, and the conversation begins with an announcement of the working directory, platform, shell, and OS version. As a result, two sessions started in different directories produce different prefixes and miss one another's cache.